**Q: How does an MCP server tell the client what kind of model it would like for sampling?**

It uses `ModelPreferences`, sent as the optional `modelPreferences` parameter of a `sampling/createMessage` request in Model Context Protocol (MCP) version 2026-07-28. Picking a "best" model is rarely simple: some are faster but less capable, and others are more capable but more expensive. This object lets the server state priorities along several dimensions to help the client choose.

```ts
interface ModelPreferences {
  hints?: ModelHint[];
  costPriority?: number;
  speedPriority?: number;
  intelligencePriority?: number;
}
```

All four fields are optional. `hints` is an array of `ModelHint` objects, and the three priorities are numbers. The preferences are advisory, so the client MAY ignore them. `ModelPreferences` is deprecated as of protocol version 2026-07-28 (SEP-2577) and remains in the specification for at least twelve months.